**Q: Confused by naming here. Claude's tool runner "doesn't support async tools." Do I have to rewrite my async tool functions as synchronous ones?**

You don't, because the phrase refers to something else. "Async tools" is the name of a Messages API feature in which Claude keeps working while a slow tool runs. The SDK tool runner (beta) lacks support for that feature.

Async functions in your own code are unrelated to it. In the Python SDK, for example, a developer using the async client marks a tool with `@beta_async_tool` instead of `@beta_tool` and defines it with `async def`. The reverse also holds: declaring a function async doesn't switch the Messages API feature on. Under the tool runner, Claude still waits for each tool's result, however the function is defined.